**Clearing away finished work from the keyboard**

A freelance translator ends each day with a pile of completed conversations in Claude Desktop. He works almost entirely from the keyboard and dislikes reaching for the mouse to tidy up each one.

The command palette handles this. It opens with `⌘K`, or with `Ctrl+K` on Windows and Linux. Claude Desktop v1.19367.0 (2026-07-07) added the ability to archive or delete the current chat, project, task, or coding session directly from it. The action applies to the current item, so he uses it while the finished conversation is open. On his Windows PC he presses `Ctrl+K` and chooses to archive a translation chat he is done with, or to delete a throwaway one. The same steps work for a project, a task or a coding session.